**My Claude Code hook blocks a few commands and returns `"allow"` for the rest. In auto mode the classifier still catches dangerous stuff behind it, doesn't it?**

Not necessarily. In auto mode a classifier reviews actions in your place, but a `PreToolUse` hook defined in a settings file or in a plugin's `hooks/hooks.json` can approve a tool call that the classifier would block. If your hook returns `"allow"` for an `rm -rf` command, for instance, that command can run without the classifier's approval. A blanket `"allow"` can therefore remove the review you're counting on.

Change the hook so that it keeps denying the commands you want stopped and, for all other calls, exits 0 with no output. Auto mode then decides on those calls.